Years ago, someone at a veterinary clinic wrote a small PHP class that builds HTTP requests by hand, and the appointment system now uses it to have Claude draft vaccination reminders. The developer who inherited the class would rather depend on a library that Anthropic itself provides.

That library exists. The Composer package `anthropic-ai/sdk` is the official Anthropic SDK for PHP, which is the client library for calling the Claude API from PHP code. The install command names two packages, the SDK and `guzzlehttp/guzzle`:

```bash
composer require "anthropic-ai/sdk" "guzzlehttp/guzzle"
```

Once both are installed, the home-made class gives way to the SDK's client:

```php
use Anthropic\Client;

$client = new Client();
```

The client reads `ANTHROPIC_API_KEY` from the environment, or another configured credential, and the reminder drafts are then requested through `$client->messages->create()`.